**Enterprise Admin Console: keeping idle Claude Desktop sessions**

The Enterprise Admin Console keeps some users' idle sessions in Claude Desktop on third-party (3P) through a per-group permission policy. In a policy for those users' group, set `chatSessionRetentionDays`, `taskSessionRetentionDays`, and `codeSessionRetentionDays` to `3650`, the longest period, and rank the policy above their other policies. If the policy leaves a key out, those users keep the period that they had for it. To keep every user's sessions, set the three keys to `3650` in the organization-wide settings and in every per-group permission policy that sets any of them.